**We plan delivery routes, and I assumed NVIDIA's plugin in the Claude marketplace would have nothing for that kind of problem. Am I wrong?**

You are, because routing is exactly where that plugin begins. NVIDIA Skills, the plugin made by NVIDIA and listed in the Claude marketplace, offers agent skills for accelerated-computing workflows. Its listing says it starts with "cuOpt vehicle-routing optimization (VRP, TSP, PDP) via the cuOpt Python API." That gives three named types of routing problem: VRP, TSP and PDP. The interface used for this optimization is cuOpt's Python API. NVIDIA's wording is "starting with", which presents cuOpt routing as the first workflow that the NVIDIA Skills plugin addresses.